**Q: What happens if I never told payroll-prep my overtime rule? Will I know what it went with?**

You should. The payroll-prep skill in Anthropic's Small Business plugin tells Claude that whenever a rule is assumed rather than stated by the owner, it must say which rule was applied. The example wording in the skill's anomaly rules is "applied weekly overtime, no daily rule on file". The reason given is practical: an owner who sees that line can correct it in five seconds, while an owner who sees only a total cannot, because the total does not show which rule produced it.